An engineer changed one character for another in a source file before the session began, and the progress display still treats that module as untouched. This is a documented limit of the Code Modernization plugin's early-access live progress pane in Claude Code. In an uplift, one of the plugin's three tracks alongside `transform` and `reimagine`, the pane finds changed modules by comparing the working copy with the legacy tree by file name and size. It uses the file API alone and runs no program inside either tree. An edit that leaves a file exactly the same size therefore escapes that comparison. The change still shows up by either of two routes: a test run in the module, or a write during the session.